A comment window of 30 days or similar length before voting on a governance amendment was judged more than the Model Context Protocol project needed. The reason given was the project's existing rhythm: its Core Maintainers, who vote on amendments, already hold regular bi-weekly meetings, which made a long period excessive. This rejected alternative belongs to SEP-2085 (Governance Succession and Amendment Procedures), a Final Process SEP created 2025-12-05 that settled on a five-day minimum and is kept as a historical record.